Developers looking for interleaved thinking (reasoning between tool calls) through Managed Agents will see no such listing for Microsoft Foundry, whether hosted on Azure or hosted on Anthropic. Claude Models on Google Cloud (Google managed) lacks one too, unlike the Anthropic managed offering on Google Cloud. On those three platforms, the listed route to the feature on supported models is the Messages API.